Tanium, whose Tanium Cloud product is sold through the Claude Marketplace, serves IT and security operators. The marketplace listing says that Tanium gives these operators accurate, real-time visibility over every endpoint, along with machine-speed control, and that this holds at any scale. Among the capabilities that the listing names is a real-time view of the entire endpoint estate, meaning all of an organization's devices, delivered in seconds.